**Q: I administer our agency's Claude for Government tenant, which has several organizations in it. One of them asked for help with its seats. Can I get into its admin pages, and how do I pick the right organization?**

Yes. Tenant administrators in Claude for Government can open the organization admin portal for any organization in their tenant. When the tenant has more than one organization, as yours does, an organization switcher appears at the top of the admin view. Use it to choose which organization you're managing.

Check the switcher before you edit anything, because all the changes you make while acting as an organization apply to that organization. The switcher's appearance is tied to the tenant having more than one organization.